**`escalate` custom tool (Claude Cookbook fraud review agent)**

`escalate` sends a risky case to a human reviewer for the final decision in the Claude Cookbook fraud review agent, built on Claude Managed Agents and MongoDB Atlas. Its description recommends it for medium-confidence, high-value, structuring or fraud-ring cases. Structuring refers to amounts kept just under a reporting threshold. The Python input schema makes only `confidence` optional:

```python
"properties": {
    "transaction_id": {"type": "string"},
    "recommended_decision": {"type": "string", "enum": ["approve", "reject"]},
    "confidence": {"type": "number"},
    "reason": {"type": "string"},
},
"required": ["transaction_id", "recommended_decision", "reason"],
```